**One word per concept when writing Skill instructions for Claude**

Instructions are easier for Claude to parse and follow when each thing has exactly one name. Picture an Agent Skill on Claude Platform for filling forms: if it calls the same item a "field," then a "box," then an "element" or "control," the wording is inconsistent. It should say "field" every time. Likewise, "API endpoint" should not alternate with "URL," "API route" or "path," and "extract" should not trade places with "pull," "get" or "retrieve." Among Skill authoring practices, this one goes by the name consistent terminology.